Creating a key and setting its policy are the two things an AWS user must be allowed to do when preparing an AWS KMS key for Claude Platform or Claude Enterprise. In AWS terms, the permissions are `kms:CreateKey` and `kms:PutKeyPolicy`. Where access to AWS KMS is limited by IP address, Anthropic's outbound addresses must also be allowed. Together these make up what AWS requires before customer-managed encryption keys (CMEK) can be set up.